**An example I copied has `title` and `citations` on the PDF block. Will Claude's Messages API reject my request if I strip them out?**

It won't. Both fields are optional on a `"document"` content block. When the block references a Files API upload, `type` and `source` are enough, so the smallest Python version is:

```python
{"type": "document", "source": {"type": "file", "file_id": uploaded.id}}
```

In that snippet, `uploaded` is the object returned by `client.files.upload(...)`. Add the extras back only if they serve you: `title` takes a label such as `"Q4 Report"`, and `citations` set to `{"enabled": True}` turns citations on. The fuller form looks like this:

```python
{
    "type": "document",
    "source": {"type": "file", "file_id": uploaded.id},
    "title": "Q4 Report",
    "citations": {"enabled": True}
}
```